**Naming an MCP tunnel at creation**

To label a new MCP (Model Context Protocol) tunnel with something people can read, such as "Internal MCP servers", put a string of at least 1 and at most 255 characters in the request body. Naming can be skipped by omitting the field or sending null. The field is `display_name`, and the Claude API's `POST /v1/tunnels` endpoint (Create Tunnel) has no other body parameter. It is part of the research-preview Tunnels API, which needs the `anthropic-beta: mcp-tunnels-2026-06-22` header and can change with no deprecation period.

```json
{"display_name": "Internal MCP servers"}
```